**What does Anthropic's sample performance review slash command for Claude Code actually cover, and how does it know which code to look at?**

Anthropic's November 25, 2025 article on CLAUDE.md files shows a custom slash command file named performance-optimization.md. A custom slash command is a saved prompt stored as a markdown file in `.claude/commands/`. This one tells Claude to review code in seven areas: database and data access, algorithm efficiency, memory management, async and concurrency, network and I/O, frontend performance, and caching. The code to examine arrives through the `$ARGUMENTS` placeholder, which sits at the end of the file:

````markdown
**Code to review:**
```
$ARGUMENTS
```
````

`$ARGUMENTS` is the placeholder that custom commands use to accept specific files or parameters.